**Where hours come from when the design step did not run**

Closed-job actuals come first, and first principles (rung 4 of the hours ladder) are used, with a label, if no actuals exist. That fallback order applies in Chain 1, the RFQ-to-quote chain, after the estimator's Gate 3, for a line lacking both a current-revision routing and a geometry estimate. The skipped design step and the reason for it are written on the internal sheet. The claude-for-manufacturing plugin's geometry estimate contract assigns this behavior to `quote-build` and classes it as degrading.